Two full curricula run side by side burn students out, according to the study-plan skill in Anthropic's claude-for-legal repository, which calls this "how students blow up in week 4." To avoid it, a student on a commercial prep course must pick one role for the plan: it either supplements the course or replaces it. Claude is instructed to put that one question to the student and hold off until it is answered. The choice is then saved in the YAML plan as `prep_course_mode: supplement | replace`.